`scheduledAt` is the send-time field on a HubSpot social post in the staging reference of the canva-creator skill, from Anthropic's small-business plugin. According to that reference, it is an ISO 8601 timestamp that includes a timezone offset, and it must be in the future relative to the time of the API call. The example request shows:

```
"scheduledAt": "2026-06-03T10:00:00Z"
```

Unless the owner specifies otherwise, Claude is told to use noon local time in the owner's timezone.